Every time Jonas asks Claude Code to look over a pull request, he pastes the same paragraph from a notes file: style problems first, missing tests second. His teammates each keep their own slightly different copy.

A skill in a Claude Code plugin replaces the pasting. A skill is a `SKILL.md` file saved in its own directory under `skills/`, for example `skills/review/SKILL.md`:

```markdown
---
description: Reviews a pull request for style and test coverage. Use when asked to review code.
---

Review the changed files. Report style problems first, then missing tests.
```

Claude reads every skill's `description`. When what the user asks for matches it, such as a request to review a pull request, Claude loads the skill's instructions and follows them. Jonas can also run it directly: in a plugin called `my-plugin`, the `review` skill is `/my-plugin:review`.